Working in WSL2, a cloud engineer named Femi wants a command-line tool in Claude Code's sandbox to authenticate without seeing his real key. He plans to swap one file under `~/.aws` for a placeholder and assumes that everything else in the folder stays out of sight.

The tool for the swap is a `"mode": "mask"` entry in `sandbox.credentials.files`, which gives sandboxed commands a sentinel (placeholder) copy while the sandbox proxy puts the real value into outbound requests. His assumption is unsafe, though. Claude Code hides common credential locations such as `~/.aws` and `~/.ssh` by default, and on Linux and WSL2, masking a file in a directory that is hidden by default can make the rest of that directory readable to sandboxed commands. Before adding the entry, Femi should look at what else the folder contains.